# Design note: where the Claude Console organization limit lives and how to reverse it

**Context.** Claude Desktop 5.11492.0 or later, running on 3P with the Claude API, can refuse **Sign in with Claude Console** for organizations outside an approved list. `forceLoginOrgUUID` holds the approved IDs, and `enforceConsoleSignInOrgList` set to `true` enforces them.

**One profile holds both keys.** The app takes `enforceConsoleSignInOrgList` from the managed profile that contains `forceLoginOrgUUID` and from nowhere else. Neither the admin console nor a bootstrap server can supply it. Windows adds a check: if the key has a registry value type that the app skips, it counts as unset and the app doesn't enforce the list.

**The profile ships at machine scope.** The whole profile goes out as machine policy (`HKLM`) on Windows or as a machine profile on macOS. User policy (`HKCU`) is unsuitable, because a user with write access to it can lift a limit delivered there.

**Rollback edits the key and keeps the profile.**

| Action | Effect |
|---|---|
| Set `enforceConsoleSignInOrgList` to `false`, or remove it | Lifts the limit shortly after the next configuration re-check, with no update or restart |
| Change `forceLoginOrgUUID` | Applies to Claude Console sign-in on the same timing, and still starts the `relaunchEnforcementHours` countdown |
| Remove the whole profile | Lifts nothing until the app restarts |

A rollback that must reach running apps therefore changes or removes `enforceConsoleSignInOrgList` inside the existing profile.